**Q: Total beginner here. Before I write any code, can I try things like web search or code execution with Claude somewhere and see how they're set up?**

Open playground in the Claude Console at platform.claude.com/playground. It includes templates that demonstrate API features such as code execution and web search, and it supports every Messages API parameter. For each run, playground shows the full SDK request and the API response, so you can see what produced a result before you build it yourself. Older guides may call this tool Workbench, which was its name until it became playground on August 18, 2026, with the aim of helping developers understand the API and build with it.